**Isn't a neutral list of features the best thing to ask Claude for when comparing us with a competitor?**

Ask for a verdict instead. Wording the request around wins, losses and draws forces Claude to take a position on every row of the comparison, where a request for a list gives you a neutral feature dump. In Claude Cowork, the key sentence of the prompt looks like this:

```text
Build a structured comparison: where we win, where they win, and where it's a draw.
```

Supply the competitor's site, pricing page and recent announcements plus your positioning doc with that request, so Claude has material from both sides to judge each row against.